**Q: Our team branches from `develop`, and I want to decide when PRs get opened. How do I make a Claude project follow that?**

Say so in words, either in the task you send or in the project instructions, the brief every new thread starts from. For example:

```text
Start branches from develop. Open pull requests only when I ask.
```

Putting it in the instructions reaches every new thread, so you state it once. Without such a direction, a cloud thread (a project task running as a cloud session) starts its new branch from the repository's default branch and can open a pull request on its own for a bug fix or another concrete change. Claude Projects are in public beta on Pro, Max, Ultra, Team, and Enterprise plans.